The `type` value inside an agent definition's `multiagent` block selects how that agent takes part in multiagent orchestration, the Claude Managed Agents beta feature for coordinating several agents in one session. This JSON gives an agent those abilities:

```json
{
  "multiagent": { "type": "multiagent_20261001" }
}
```

Amazon Bedrock is the exception. There the block accepts `coordinator` as its only type, so `multiagent_20261001` cannot be used. Advisor models, which a session's primary thread consults for guidance, are also missing on that platform.